**Scoping a project: it involves reading charts from image files, plus a few extras. What does Claude Platform cover beyond plain text chat?**

The chart reading falls under vision, the feature through which Claude reads and analyzes images that you send to it. All current models, including Claude Opus 5.6, Claude Sonnet 5.6 and Claude Haiku 5.5, support image input alongside text, with text as the output. For the extras, the platform's features and tools also include thinking, web search, file handling, streaming, computer use, fast mode and prompt caching. Custom tools, structured outputs, effort and the MCP connector belong on the list as well.